**I put `await super.close()` at the bottom of my TypeScript browser driver's `close`, after killing the browser. Fine?**

Flip it. When a driver for Claude's browser toolset (beta in Anthropic's TypeScript and Python SDKs) overrides `close`, the base class's `close` should run first. That way no call is still using the browser when your backend shuts it down. Anthropic's example for a subclass of `BetaAbstractBrowserToolset20260801` reads:

```typescript
override async close(): Promise<void> {
  await super.close();
  if (!this.backend.closed) {
    await this.backend.close();
  }
}
```

`backend` is your wrapper around a browser automation library, and the `closed` check skips the shutdown if it has already happened. A Python driver keeps the same order, starting with `super().close()` and following with `self.backend.close()` when `self.backend.closed` is false.